If an audit of captured requests needs to cover the turns that follow a summary, give the summary its own `assistant` message at the start of the history. Tucking it in as the first content block of the first kept message is equally valid for the Claude API, but `prefix_diff.py`, the request-comparison script for preserved-thinking migration, leaves the kept turns unchecked in that layout. The summary in question is the `compaction` block from on-demand compaction, beta `compact-2026-09-04`.